**Q: I'm curious about the backstory here. What did the people behind Gradient Labs see in support automation that made them think there was a gap to fill?**

The insight dates from their time at Monzo. According to Anthropic's case study on Gradient Labs, Dimitri Masin, Neal Lathia and Danai Antoniou noticed a pattern there across customer support automation: companies reported automation rates of 40-50%, but the queries being automated were simple ones that took minimal time anyway. That observation pointed them to what the case study calls the real opportunity, which was automating complex, time-consuming queries that create meaningful operational impact. Gradient Labs pursued that opportunity with a customer support platform for financial institutions.